A regional radio network turns road-incident feeds into traffic bulletins with the Claude API. The developer's savings report shows a lower cost per bulletin and unchanged wording quality, yet producers say the scripts now miss their slots.

The report measured dollars only. A cost lever can leave output quality intact and still add latency. Batch processing adds more than any other lever, and re-running failed tasks at higher effort also adds delay. This pipeline adopted both.

When a project is constrained by spend and by speed, each lever should be reported with seconds beside dollars. The developer adds a response-time column to the report, which makes visible that a batched bulletin is cheaper but later. If response time proves to be the real constraint, the claude-api skill's `latency-optimize` workflow fits better than `cost-optimize`, which targets spend.